# How to Run a Linear Project Through the GraphQL API

These steps follow the linear-api skill reference in Anthropic's claude-tag-plugins repository.

**1. Check what already exists.** Call `projects(filter, first)`. Its filter type, `ProjectFilter`, supports `status`, `health`, `lead`, `members`, `accessibleTeams` and date fields.

**2. Create the project.** The mutation accepts these inputs:

```graphql
projectCreate(input: {name, teamIds, description, statusId, leadId, memberIds, startDate, targetDate})
```

Later changes go through the mutation `projectUpdate(id, input)`. Mutations want UUIDs, and each returns a `success` value that should always be checked.

**3. Add milestones.** Use `projectMilestoneCreate(input: {projectId, name, targetDate})`. Read milestones back individually with `projectMilestone(id)` or together with `project { projectMilestones }`.

**4. Read where the project stands.** Two fields describe it. `status.type` gives the stage: `backlog`, `planned`, `started`, `paused`, `completed` or `canceled`. `health` gives the outlook: `onTrack`, `atRisk` or `offTrack`. Avoid the old string field `state` on `Project`, since it is deprecated and `status` takes its place.

```graphql
project { id name status { name type } health progress targetDate }
```

**5. Post a status update.** A project update is a status post carrying `body`, `health`, `user`, `project` and `createdAt`. Publish one with `projectUpdateCreate(input: {projectId, body, health})`. Retrieve posts with `projectUpdates(filter)` or `projectUpdate(id)`. Note that the name is shared: `projectUpdate(id)` reads a post, whereas `projectUpdate(id, input)` edits the project itself.

**6. Remove or restore the project.** `projectDelete(id)` sends it to the trash and `projectUnarchive(id)` brings it back. Do not reach for `projectArchive`, which is deprecated in favor of `projectDelete`.